**Q: A colleague told me the Claude API has two different analytics endpoints for project activity. Did she have that right?**

A: She did. The Claude API's beta organization analytics endpoints include both of these:

```
GET /v1/organizations/analytics/apps/chat/projects
GET /v1/organizations/analytics/projects
```

The longer path is named Get Chat Project Usage, and the shorter one is named Get Project Usage. Anthropic's API reference gives them the same one-line description: "Get per-project activity for a given day, with cursor-based pagination." Either call therefore reports activity project by project for a single day and returns the results in pages tracked by a cursor. The visible difference is the `apps/chat` segment in the first path.